**Is there a cleaner way to get Claude Code's output out of the terminal than dragging over it with the mouse?**

There are two commands for this, and they differ in how much they take and where it goes.

```
/copy
```

This puts Claude's last response on your clipboard, ready to paste somewhere else.

```
/export
```

This writes the whole conversation to a file.

Reach for `/copy` when you only want the answer you just received, and for `/export` when you want the full exchange saved. Both are typed inside the Claude Code session, and neither requires selecting any text by hand.